Before letting a script create things in her team's workspace, an engineering manager asks what exactly will appear there. The script is `./agents/setup.sh` from Anthropic's road trip planner quickstart.

It runs `ant apply`, which creates four resources:

1. An environment whose networking is limited to `developer.nps.gov` and `api.windy.com`, the two vendor APIs the agent calls.
2. A vault, which later receives the vendor credentials.
3. A reviewer agent that runs on Opus with a review-only prompt.
4. A planner agent with bash turned on and `web_search` and `web_fetch` turned off. It has a `multiagent` coordinator roster that names the reviewer's file.

The ID of each resource is written to a lockfile called `claude-lock.json`, so she can read that file afterward to see what was made.